**Q: How do I try out a plugin skill on my own machine?**

Install the plugin locally. The skill-development skill in Anthropic's plugin-dev plugin for Claude Code gives this procedure for testing plugin skills:

```bash
# Test with --plugin-dir
cc --plugin-dir /path/to/plugin

# Ask questions that should trigger the skill
# Verify skill loads correctly
```

The `--plugin-dir` option takes the path to the plugin, shown here as `/path/to/plugin`. With the plugin installed this way, two steps remain: ask questions that should trigger the skill, and then verify that the skill loads correctly.